**What is the Slack plugin in Anthropic's knowledge-work-plugins repo actually for?**

It holds the configuration that connects Slack to two tools, Cursor IDE and Claude Code. You'll find it under `partner-built/slack` in the anthropics/knowledge-work-plugins GitHub repository. Once it is set up, your agent can work directly in your Slack workspace from natural-language requests. Searching messages, sending communications and managing canvases are among the things it can do, and the plugin's README says there is more beyond those three.